build-targeted-lead-list is a skill included in the Enginy plugin for Claude. The marketplace listing says it finds prospects by role, industry, location or buying signal. It offers two routes: searching existing records, or previewing AI Finder matches together with the estimated credits before a list is imported.